**Binders to other receptors as negatives for PD-L1**

A protein that binds some other receptor can act as a negative control in a PD-L1 screen while matching the format of the designs. The binder-gauntlet skill in anthropics/life-sciences, which designs de novo miniprotein binders, has two such entries under the role "negative — format-matched". One is a de novo miniprotein that binds another human receptor, and the other is an affibody against another receptor. They are taken from PDB 6DG6 (the Neoleukin-2/15 chain) and PDB 3MZW (the affibody chain).